Availability of message threads, the Messages API beta that kept a conversation on the server, covered four platforms at its November 2, 2026 release:

- Claude in Microsoft Foundry
- Claude Models on Google Cloud (Anthropic managed)
- Claude Platform on AWS
- The Claude API

The beta header was `message-threads-2026-08-12`. On Google Cloud, the Anthropic managed offering was the only one named.